A command inside Claude Code's Bash sandbox can be given Unix socket access narrowly or broadly. On macOS, the narrow route is to name the specific socket paths the command may use, which you do in `sandbox.network.allowUnixSockets`. The broad route opens every Unix socket to sandboxed commands, and its key is `sandbox.network.allowAllUnixSockets`. There is no scope restriction on either one, so user, project, local and managed settings files can all contain them.